# Questions and Answers: Tool Controls for Managed Agents on Amazon Bedrock

**Which memory tools exist in Claude Managed Agents on Amazon Bedrock?**
There are seven, and the type `BetaManagedAgentsMemoryToolName` lists them: `memory_list`, `memory_read`, `memory_search`, `memory_write`, `memory_str_replace`, `memory_append` and `memory_delete`.

**How does one memory tool get settings that differ from the default?**
An override object, `BetaManagedAgentsMemoryToolConfigParams`, offers two fields for this. The `enabled` field, an optional boolean or null, controls whether the tool is enabled and available to Claude. The `permission_policy` field, also optional or null, sets the permission policy for that tool. Each of them overrides the `default_config` setting.

**What values can a memory tool's permission policy take?**
It is a `BetaManagedAgentsAlwaysAllowPolicy`, a `BetaManagedAgentsAlwaysAskPolicy` or a `BetaManagedAgentsAutoPolicy`. No other policy types are listed for the field.

**Does the client approve the command that lists sandbox skills?**
No. A sandbox skill is a folder of skills for the session's sandbox, and the service makes the list of those skills by running a fixed command inside the sandbox. It never asks the client to confirm that command.

**Which endpoint lists the versions of an agent?**
List Agent Versions is a GET request on the agent's own path followed by `/versions`, with the agent's ID in place of `{agent_id}`:

```
GET /anthropic/v1/agents/{agent_id}/versions
```